Four skills named knowledge-capture, meeting-intelligence, research-documentation and spec-to-implementation come packaged together inside a single Claude marketplace plugin, whose listing calls them the 4 official Anthropic Notion skills. That plugin is Notion Memory, which provides long-term memory for Claude across sessions via Notion. It ships those four alongside its own notion-memory skill, so its contents go beyond memory alone.